**Q: Our app switches web search on and off per request, and sometimes fast mode too. We never edit the system prompt, so why do Claude cache hits drop?**

Those switches affect the system level even though your text is unchanged. In Claude prompt caching, three toggles invalidate both the system cache and the messages cache while sparing the tools cache:

- Enabling or disabling web search, which modifies the system prompt
- Enabling or disabling citations, which also modifies the system prompt
- Moving between `speed: "fast"` and standard speed

The cache is ordered `tools` → `system` → `messages`, so invalidation at the system level carries into messages too. Your cached tool definitions survive. To keep system and message hits, hold these settings constant across requests that should share a cache.